**Q: I'm writing a switch statement for failed MCP auto-connect token exchanges in the Compliance API. What are the failure categories, and is the list complete?**

On the `mcp_server_managed_auth_token_exchanged` activity from `GET /v1/compliance/activities`, the optional `error_type` field gives a short classification of why the exchange failed when `outcome` is "failure". Its values include:

- "authorization_server_rejected"
- "authorization_server_unavailable"
- "identity_provider_rejected"
- "sso_session_invalid"
- "sso_connection_unsupported"
- "connector_scope_not_granted"
- "identity_assertion_refused"

The list is not closed. Values may be added over time, so give your switch a default branch that treats any unrecognized `error_type` as a generic failure. This activity covers enterprise managed authorization (auto-connect), where a user tries to obtain an access token for an MCP server.